Every test run that Claude launches on Lucia's Ubuntu machine dies with `apply-seccomp: write /proc/self/setgroups`. She has been copying the commands into her own terminal to get work done.

These failures come from Bash sandboxing in Claude Code, the feature that runs Claude's shell commands under limits on file writes and network hosts. On Ubuntu, adding an AppArmor profile for bubblewrap is the fix in two situations: when AppArmor stops bubblewrap, and when sandboxed commands fail with the `apply-seccomp: write /proc/self/setgroups` error that Lucia sees. The profile allows user namespaces for `/usr/bin/bwrap`.

She should weigh one cost before adding it. The permission isn't limited to Claude Code. Until she removes the profile, other programs on the computer can use bubblewrap too and so bypass Ubuntu's security restriction on user namespaces.